`betas` is an optional list of strings on the `anthropic_beta_claude_tag_slack_channel` data source in the Anthropic Terraform provider (public beta). Its values go into the `anthropic-beta` header. They are added to `experimental-claude-tag-2026-10-21`, which this data source always sends, and to the values in the provider's own `betas`.

```hcl
data "anthropic_beta_claude_tag_slack_channel" "example" {
  id    = var.channel_id
  betas = var.extra_betas # list of strings
}
```